To keep an equity research report from resting on thin assumptions or vague scenarios, two of its parts are singled out for length and detail. Between 2,000 and 3,000 words go to Projection Assumptions, broken down by product and by region, while 1,500-2,000 words go to Scenario Analysis, where the Bull, Base and Bear cases each need specific parameters. Three or four key executives also receive bios of 300-400 words apiece. The requirements belong to Task 5 (Report Assembly) of the initiating-coverage skill in Anthropic's anthropics/financial-services repository.